**Eval tool for Claude Text to SQL?**

*Which one does the Cookbook use, and what are the commands?*

It uses Promptfoo, an open source toolkit for evaluating LLMs. The Claude Cookbook guide "Text to SQL with Claude" (September 23, 2024) builds its evaluation framework on Promptfoo, with the configuration in `evaluation/promptfooconfig.yaml`, which is where the Haiku model and the Sonnet model under test are set. Two commands do the work:

```
promptfoo eval
promptfoo view
```

The first command runs the evaluation, and the second renders the results. The pass rates, latencies, token counts and costs charted in the guide are hardcoded from a recorded run on Claude 3 Haiku and Claude 3.5 Sonnet, so running `promptfoo eval` yourself is how you get numbers for current models.